**Q: What kind of eval do I need before making a multi-turn Claude API troubleshooting agent more concise?**

One whose user turns respond to the agent's replies. An eval here is the set of test tasks on which you compare versions, and for this change the user side has to react to what Claude actually said.

The reason is that shorter replies alter what the user sees, and that can alter what happens next. A clipped troubleshooting step might lead the user to ask a follow-up that the longer version would have avoided, or the conversation might take a different path altogether. User turns that stay the same whatever the agent says can't show those effects, even though each shorter reply finishes sooner.